# Troubleshooting a failed Update Bundle Repositories call

**Symptom:** a request to the Claude API's beta endpoint `POST /v1/organizations/claude_tag/bundles/{bundle_id}/repositories`, which sets the GitHub repositories that a Claude Tag Bundle grants Claude access to, is rejected.

**First step:** read `error.details.error_code` in the response body. The endpoint can also return the general HTTP errors that apply to any method.

## 400 codes about the repository lists

The body's lists are `repositories` (write access) and `read_only_repositories` (read-only access).

- **`repository_not_available`**: an added entry names nothing available to the organization. Any entry that a list does not already hold has to be available.
- **`repository_renamed`**: an added entry is the former name of a repository that is available to the organization. Replace it with the current name.
- **`repository_limit_exceeded`**: the update adds an entry, and the request or the Bundle would hold more than the limit. Each list allows at most 1,000 distinct entries when the update adds one.
- **`repository_read_only`**: an entry added to `repositories` would raise read-only access that the Bundle grants, and `read_only_repositories` is missing from the request. Resend with both lists.
- **`repository_writable`**: an entry added to `read_only_repositories` names a repository that the Bundle grants write access to, and `repositories` is missing from the request. Here too, both lists are needed.

## Other codes

The remaining 400 codes are `bundle_attachment_not_supported`, `bundle_on_call`, `cmek_not_ruled_out` and `cmek_operation_unsupported`.

Five codes come with HTTP 403: `api_key_scope_missing`, `claude_tag_writes_not_enabled`, `compliance_configuration_restricted`, `organization_level_scoped_api_key_required` and `remote_sessions_not_enabled`.

One code comes with HTTP 409: `slack_channel_set_up_settings_conflict`.